**Watching the current user's status in a Zoom app**

To see whether the current user's audio is muted or video is started, a Zoom Apps SDK app reads `audio` (`{ muted: true/false }`) and `video` (`{ started: true/false }`) from the `onMyMediaChange` event. Broader changes to the same user's context, including role, name and mute status, arrive with `role` and `screenName` through a second event, `onMyUserContextChange`.

```javascript
zoomSdk.addEventListener('onMyMediaChange', (event) => {
  const { audio, video } = event;
});

zoomSdk.addEventListener('onMyUserContextChange', (event) => {
  const { role, screenName } = event;
});
```